Metrics-review, part of Anthropic's Product Management plugin, gathers data in one of two ways. If a product analytics tool is connected (the skill marks it with the placeholder `~~product analytics`), Claude is told to pull key metrics for the period, comparison data covering the previous period, the same period last year and targets, and segment breakdowns if they are available. With no such tool connected, the instruction is to ask the user for metric values as a pasted table, screenshot or description, along with comparison data and context on recent changes such as launches, incidents or seasonality.